A junior developer was touched without consent at a social event during Anthropic's conference. She wants to tell someone, but fears being overheard, being made to face the man, or having her name passed around. The Code with Claude Code of Conduct describes how staff take a personal report, and it addresses each fear. Staff will ensure that she is safe and cannot be overheard, and they ask what happened once she is safe. They may involve other conference staff so that the report is handled properly, and they commit to handling it as respectfully as possible. She is welcome to bring someone with her for support. The document says, "You will not be asked to confront anyone," and it states that her identity will not be disclosed to the individual involved or to other attendees.